**Q: The crew's fix was nearly what I wanted, so I figured I'd add my own commits on its `review-crew/pr-N` branch. That's safe, isn't it?**

It isn't. The pull request review crew (`pr-review-crew` in anthropics/claude-quickstarts) rewrites `review-crew/pr-N`, the branch behind its stacked fix pull request, on each run. Commit your own changes somewhere else.

The stacked pull request itself may also go away. The crew can offer fixes either as suggested changes or as one stacked pull request. When a later push offers its fixes as suggested changes, or when no fix remains, the crew closes its own stacked pull request and leaves a comment saying why. A suggestion that is already on the pull request is not posted again.